**Got a few skills and connectors working nicely in Claude. Best way to hand the whole setup to my team?**

Package them as a plugin. Plugins bundle skills (reusable instructions, scripts, and resources that teach Claude a task), connectors (access to your tools and data), and more into one shareable package. They are made for chat, Cowork, and Claude Code, so the feature covers teammates who talk to Claude in chat, those who delegate desktop work through Cowork, and those who code in a terminal or IDE. When the aim is to give a whole team a ready-made setup, Plugins are the feature to choose.